**Keeping hold of promises made across Slack**

Agreeing to a task in one Slack channel and then losing track of it is a common way for follow-ups to slip. The remedy is to gather each promise in one place that Claude reads: forward the message where you said yes, or post a brief description of the commitment. With Claude Tag, which is Claude in Slack, that place is a personal channel created for you and Claude alone, and Claude can track the commitments collected there.